# Code review: a cost summary for Managed Agents sessions

The Python function below takes a parsed session object, as returned by Create Session (`POST /v1/sessions`) in the Claude Managed Agents beta.

```python
def summarize(session):
    return {
        "billable_seconds": session["stats"]["active_seconds"],
        "cost": session["usage"]["list_cost"]["amount"],
        "searches": session["usage"]["server_tool_use"]["web_search_requests"],
    }
```

**Comment 1: wrong `active_seconds`.** The session object has this field twice. `stats.active_seconds` adds up the active time of each thread separately, so concurrent threads inflate it relative to wall-clock activity. `usage.active_seconds` measures the seconds in which at least one thread was in running status, counting overlap once, and runtime cost is priced on that duration. A value named `billable_seconds` has to come from `usage`.

**Comment 2: `list_cost` may be missing.** It stays absent until cost tracking is available for the session, and its type also permits null. When present, it is the cumulative cost over all turns at public list rates, shaped like `{"amount": "2500", "currency": "USD"}`. The amount is a string, and the currency should be kept with it.

**Comment 3: `server_tool_use` has the same gap.** It does not appear until server-tool tracking is available. It also counts two kinds of server-executed request, `web_search_requests` and `web_fetch_requests`, and the summary ignores the second.

Revised version:

```python
def summarize(session):
    usage = session["usage"]
    cost = usage.get("list_cost") or {}
    tools = usage.get("server_tool_use") or {}
    return {
        "billable_seconds": usage.get("active_seconds"),
        "cost_amount": cost.get("amount"),
        "cost_currency": cost.get("currency"),
        "searches": tools.get("web_search_requests"),
        "fetches": tools.get("web_fetch_requests"),
    }
```

Missing values now come through as `None`, which keeps "not yet tracked" distinct from zero.